An irrigation controller for vineyards needs one clear rule for each agent request: ask the grower, open the valve, or leave it alone. Its nested `if` statements default to opening the valve.

The TypeScript reference custom tool loop for Claude Managed Agents (`@anthropic-ai/sdk` 1.19.0 or later, beta namespace) never runs a tool by default. It uses the state recorded from events, falling back to the call's `evaluated_permission`:

```typescript
const state = states.get(call.id) ?? call.evaluated_permission;
if (state === "ask") return confirm;
if (call.type !== "agent.custom_tool_use" || state === "deny" || state === "closed") return;
if (state === "allow") return run;
return () => Promise.reject(new Error(`Not running ${call.id}: its permission is ${state}`));
```

`confirm` prompts the user and `run` executes the tool. `ask` prompts for any kind of call. `allow` runs only custom tool calls. Denied, closed and non-custom calls need nothing. A custom call with any other permission value isn't run: the error is logged and the process exits.